A `401` error from an MCP server calls for a new session in self-hosted Claude Managed Agents if the tools are still missing after a retry, and that session needs a vault holding the MCP server's credential. The general sequence for missing MCP tools starts earlier. Correct the connection or authentication failure, checking for an MCP server inside your network that your server may reach a private address. Then send the session a message, since most failed connections are retried on each turn, though some never are.